The eligibility rules for subscriber API credits, the monthly Claude API credits bundled with certain Claude plans, check three things. First is the plan type: Max, Ultra, and Team qualify, whereas Free, Pro, and Enterprise don't. Second is the plan's status, which must be active and in good standing. Third is time on the plan, because a new subscriber can claim the credits only after 7 days on an eligible plan.